"It felt snappier on Tuesday" is all the evidence a team has for a tweak to its parking-ticket appeal drafter, built on the Claude API. They now want real numbers but have not decided what to record or how to set old against new.

This is the moment for `shared/latency-optimization/measuring.md` in the claude-api skill. The `latency-optimize` workflow turns to it once something is going to be timed, and not before. It covers four topics: what to log, percentiles, comparing two versions, and the probe, a script that times one request shape without running the app.

The workflow compares within one run: the current setup is timed beside the change, on the same tasks, from the same client, never against an earlier number. A difference inside the noise is reported as "can't tell". Results are put in terms of people waiting, such as "the slowest 1 in 10 replies take 14 s".